**Q: We plan to deploy the Claude for Financial Services agents through the Managed Agents API, behind our own workflow engine. Am I right that they can still produce PowerPoint and Excel files that way?**

You are right. The financial-analysis plugin in Anthropic's anthropics/financial-services repository has two skills for this case. The pptx-author skill produces a `.pptx` file headlessly, and xlsx-author produces a `.xlsx` file headlessly. Both are meant for Managed Agent mode, meaning deployment through the Claude Managed Agents API, which is the alternative to installing the same agents as Claude Cowork plugins. Neither pptx-author nor xlsx-author has a slash command.